**scVI as the first stage of a scANVI reference model**

scVI (`scvi.model.SCVI`) is trained first, without labels, when a scANVI reference model is built in the label transfer workflow of the scvi-tools skill in Anthropic's bio-research plugin. The reference atlas `adata_ref` is set up with its `counts` layer and its `batch` key. The model is then created with `n_latent=30` and trained with `max_epochs=200`.

```python
scvi.model.SCVI.setup_anndata(
    adata_ref,
    layer="counts",
    batch_key="batch"
)

scvi_ref = scvi.model.SCVI(adata_ref, n_latent=30)
scvi_ref.train(max_epochs=200)
```